A stock-research assistant rebuilds its system prompt on each call to include the current time, and it sends a shorter tool list when asking for a summary. The developer notices that earlier reasoning from claude-opus-5-5 no longer survives a summary.

On models with preserved thinking, Claude API compaction (beta, header `compact-2026-09-04`) keeps thinking valid in kept turns, the turns after the compaction block, only while `system` and `tools` stay constant. They must match in three places: the requests that produced the thinking, the compaction request, and the requests that follow. A changing timestamp in `system` and a trimmed `tools` list both break that match.

She freezes the system prompt and sends the same tool list everywhere, including on the compaction call. One exception exists: a tool marked `defer_loading: true` that nothing has referenced is not held to this rule.